A startup's only attorney gets a message from the finance lead: what do the company's three reseller agreements say about payment terms? A general explanation of contract law will not help, because the answer lies in the company's own paperwork, which is stored in GC AI.

In the GC AI plugin for Claude, ask handles this kind of request. It poses a legal question grounded in the user's GC AI knowledge base, and it can optionally be directed against specific documents. The attorney can therefore aim the question at just those three agreements, or leave the documents unspecified. According to the plugin's Claude marketplace listing, ask is meant for legal research, summarization, or Q&A over the user's own files, playbooks, and skills.